**Choosing a deliverable in the Chronograph GP plugin**

From a team's Chronograph data, the Chronograph GP plugin for Claude produces portfolio-company one-pagers, fund quarterly review packs, markup/markdown briefs, TVPI (total value to paid-in capital) attribution and budget-vs-actuals analysis. This guide covers the choice among the first three.

**If the document is about a private equity portfolio company,** use `chronograph-portfolio-company-one-pager`. It generates one-pagers, investor reports and quarterly updates for LPs (limited partners). The result is fully styled, self-contained HTML. Data can arrive by either of two routes: live through the Chronograph MCP (Model Context Protocol) connection, or from an uploaded Excel model. A team that has its figures in an Excel model can therefore upload that model as the input.

**If the document must cover one fund as a whole,** use `chronograph-fund-quarterly-review-pack`. It builds a consolidated quarterly review pack for a single fund from Chronograph data. The pack has a fund-level summary and then a one-pager section for every portfolio company that the fund holds.

**If the question is which valuations moved this period,** use `chronograph-markup-markdown-brief`. Drawing on Chronograph investment metrics, it finds the portfolio companies that were marked up or marked down, puts a number on each change, surfaces the stated basis and ranks the list by impact on fund NAV (net asset value).

For questions about the composition of a fund's total value, or about operating results against plan, the remaining two outputs apply: TVPI attribution and budget-vs-actuals analysis.